A data engineer asked to reproduce a revenue figure finds that a bare vendor name tells him nothing about which company, item or quarter was requested. The report template of S&P Global's earnings-preview-beta skill forbids that gap in its Appendix, the table that sources every claim: "Never write just "S&P Capital IQ" with no detail." Raw S&P data such as revenue, EPS, prices and market cap carries the label plus the specific MCP function call with its parameters:

```
get_financial_line_item_from_identifiers(identifier='WMT', line_item='revenue', period_type='quarterly', period='Q3 FY2026')
```

Calculated values, including margins, growth rates, P/E and returns, need the full formula in the `formula` CSS class. Every number in that formula must be a clickable `<a class="data-ref">` link to its own appendix row, so he can follow a result back to each input.